A solutions architect tracing Anthropic's Long-Horizon Coding Agent Demo understands how an issue gets approved but wants to know what happens between approval and finished code. The handoff begins with the agent builder workflow, which acquires a lock and then invokes AWS Bedrock AgentCore. Next, the Bedrock entrypoint clones the repository and starts the Claude agent. The agent builds the requested feature by following the build plan, a BUILD_PLAN.md file that it locates through `PROJECT_NAME`. While it works, it takes screenshots and runs tests. The sequence he sketches is therefore lock, AgentCore invocation, clone, agent start, and then the build with its screenshots and tests. The demo was made for AWS re:Invent 2025, and its repository is archived.